**Q: I'm new to the CoCounsel Legal plugin. Once I ask a legal question and Claude kicks off Westlaw Deep Research, what should I expect to see first?**

You should get a short confirmation. The `cocounsel-legal:deep-research` skill, part of the CoCounsel Legal plugin in the anthropics/claude-for-legal repository, tells Claude to inform you that deep research is underway and to briefly restate your legal question in natural, professional language. Claude starts the job with this call:

```
legal_research_start_deep_research(query, jurisdictions)
```

The call returns a `conversation_id`, the identifier for that research session, along with an initial `status`. Claude is told to save the `conversation_id` for later calls and not to show it to you, so the message should cover only the research and your restated question.